The `/statusline` command in Claude Code sets up the status line, the customizable bar at the bottom of the interface, from a natural language description of what you want displayed. Claude Code generates a script file in `~/.claude/` and updates your settings automatically. If it asks for permission during setup, approve the file edit prompts.

```text
/statusline show model name and context percentage with a progress bar
```